**Q: We keep everything in Notion, and my partner likes Canva. Can the small-business plugin's cash forecast land in one of those?**

It can, if that is the owner's stored output preference. The cash-flow-snapshot skill in Anthropic's small-business plugin supports docx, md, notion and canva preferences for its forecast page. The first two produce a DOCX or markdown file. A Notion page is created through the connector at a named destination, never overwriting anything. A Canva Doc is a new design each run, named with the date, and its tables become lists. When Notion or Canva isn't connected, Claude falls back to the visual HTML artifact and says that is why. The XLSX workbook still ships alongside.